Code that reads advice from `advisor_tool_result` blocks is written for the advisor server tool on the Messages API and won't find those blocks in Claude Managed Agents (beta). There, guidance from the consulted model comes through thread events. A developer moving over will also find nowhere to put `max_uses`, `max_tokens`, or `caching`. Those three fields don't exist on the Managed Agents `advisor` setting, which lives in the agent's `multiagent` block and isn't offered on Amazon Bedrock.